**Q: Here's a log line that confuses me. A Claude Managed Agents idle event has `stop_details.type` set to `refusal`, yet `stop_reason.type` holds some other value. Which do I believe?**

Treat that turn as refused. In Claude Managed Agents, `stop_details.type` being `refusal` is sufficient by itself, whatever `stop_reason.type` says. A different value in `stop_reason.type` doesn't cancel it, because either field can be the only place a refusal shows.

So your log line isn't a contradiction that you have to resolve by picking a winner. The rule works in both directions: `refusal` in `stop_reason.type` alone also means the turn was refused. If your code returns early as soon as `stop_reason.type` isn't `refusal`, it will miss exactly the `session.status_idle` event you're looking at. Make it read `stop_details.type` as well.